A reviewer who rejects a tool call in Claude Managed Agents usually has a reason, such as the agent picking the wrong directory. That reason can be passed along, and the platform surfaces it to the agent so the model knows the cause of the refusal. It travels on the same `user.tool_confirmation` event as the `'deny'` verdict and is not used with `'allow'`. The optional field that holds it is `deny_message`, shown in this TypeScript payload:

```ts
const denial = {
  type: 'user.tool_confirmation',
  tool_use_id: event.id,
  result: 'deny',
  deny_message: 'Wrong directory; use the build folder.',
}
```